**A Python agent crashes mid-stream on broken tool JSON**

An unhandled exception during streaming, on a Claude API tool with unbuffered input (`eager_input_streaming`), can mean the model's JSON was beyond what the Python SDK's tolerant parser could read. A `try` around only the tool-execution code misses it, because the failure comes from iterating the stream. Put the guard around the complete `with` block, or around the loop when using a beta tool runner. The exception to catch is `ValueError`.

```python
try:
    with client.messages.stream(...) as stream:
        for event in stream:
            ...
except ValueError:
    ...  # capped retry
```